Mei's notes for the marketing team's weekly plan are patchy. One line says only "newsletter, ask Jo," and another mentions a brief with no deadline. The missing details sit in Slack threads and in files on Google Drive, and she usually hunts them down by hand before writing anything up.

Connectors help here. Slack and Google Drive are examples of connectors that can be added to Claude, and with them added, Claude can fill in the gaps when it creates an artifact, meaning a piece of work such as a team doc built from a chat.

Mei adds the Slack and Google Drive connectors, gives Claude her rough notes and asks for a doc her team can edit. Claude creates it beside the conversation. What she can make and share depends on her Claude plan.